**Which platforms can I use Agent Skills on, and are they still a beta feature anywhere on that list?**

Agent Skills, the modular capabilities that Claude uses automatically when relevant, are stable on all four supported platforms:

- Claude API
- Claude Platform on AWS
- Claude Models on Google Cloud (Anthropic managed)
- Microsoft Foundry (hosted on Anthropic)

None of the four carries a beta status. The parenthetical qualifiers are part of the conditions: the Google Cloud entry is the Anthropic managed offering, and Foundry support covers Hosted on Anthropic deployments only. Foundry also lacks the skill version download endpoint, `GET /v1/skills/{skill_id}/versions/{version}/content`.